Counting started runs by counting "running" notifications gives inflated numbers in Claude Managed Agents (beta). Imagine a dynamic workflow run that begins, pauses at the session budget (the spend cap whose amount is in cents, so `"500"` is $5), and continues once the budget is raised. The client sees the run reported as running, then paused through `workflow_run.status_idle`, then running a second time, and further budget pauses would repeat the cycle. Deduplicate on `workflow_run_id`, because the repeated event, `workflow_run.status_running`, is sent after every resume from a budget pause.